`StringNotEqualsIfExists` is the condition block where Anthropic's exception goes in a resource control policy (RCP) Deny statement that blocks outside principals, for EFS customer-owned storage on Amazon S3 (Enterprise Frontier Safeguards, beta). Put the account beside the organization ID:

```json
"StringNotEqualsIfExists": {
  "aws:PrincipalOrgID": "o-exampleorgid",
  "aws:PrincipalAccount": "804820989669"
}
```

A statement that already lists accounts under `aws:PrincipalAccount` takes the ID in that list, not on a second line. The line exempts all principals in Anthropic's account, for all actions and resources the statement covers. A narrower exception should suffice, yet Anthropic has seen **Test setup** pass only with the account-wide form.